Larisa Cavallaro, an AI Automation Engineer at Zapier, distinguished two effects of Claude Cowork in Anthropic's customer Q&A. The most obvious one, she said, was speed and scale, but the deeper one was access. She described being able to interact with layered data in ways she couldn't before, to build clear visual reports in minutes rather than waiting on someone else, and to make the case for something with evidence.